# Questions from Claude Code plugin authors

A Claude Code plugin is a folder of components, such as skills, agents, hooks, and MCP servers, together with a `plugin.json` manifest that names it.

### My plugin works in Claude Code, but part of it is missing on claude.ai. Did I package it wrong?

Not necessarily. One plugin folder installs in Claude Code, on claude.ai, and in Cowork, but the surfaces don't all load the same set of components. Certain components work only in Claude Code. Look up the missing component in the component support table, which shows what loads on each surface.

### Do I have to maintain a separate version for Cowork?

No. The folder you built for Claude Code is the folder that installs in Cowork and on claude.ai. The limit to plan around is component support, since Claude Code-only components won't load there.

### I suspect my directory layout is off. Is there a complete plugin to compare against?

Yes. Anthropic's own plugins are in the `plugins` directory of the GitHub repository `anthropics/claude-plugins-official`, at https://github.com/anthropics/claude-plugins-official/tree/main/plugins. They are full, worked examples of the Claude Code plugin layout.

### Which of those should I open first?

`code-review` and `feature-dev` are two Anthropic plugins in that repository, and either one shows a complete layout. Compare your structure with theirs. One mistake to check for is a `skills/` directory placed inside `.claude-plugin/`, which makes the plugin load with its skills missing. Move `skills/` to the plugin root and run `/reload-plugins` in the session.